# Guided setup or manual steps for a Claude Code self-hosted environment?

A self-hosted environment (public beta, Team and Enterprise plans) runs Claude Code cloud sessions on your organization's infrastructure through runner processes that you deploy. There are two ways to create the first one, and two questions decide between them.

**Can you sign in as an Owner on this machine?** The guided setup depends on it. The machine must be signed in through `claude auth login` with an account that holds an Owner role. An API key or a third-party model provider isn't a substitute: the session starts, but its organization checks fail.

**Can the host run an interactive session?** The guided setup is itself an interactive Claude Code session.

## Two yes answers: guided setup

```bash
claude auth login
claude self-hosted-runner setup
```

The session walks you through creating the environment in the admin UI, starts a local runner, confirms that it registers, and writes a cheat sheet to `./runner-setup/CHEAT-SHEET.md`. Check your version first. Before Claude Code 2.1.224, the same command opens an ordinary Claude session with those words as the prompt.

## Either answer is no: manual steps

Choose the manual steps when an interactive session isn't possible on the host. Choose them as well when an Owner has already created the environment and given you its secret, because the guided setup would need an Owner sign-in that you don't have.

Lacking the Owner role doesn't block the host-side work. The runner and terminal steps require no claude.ai role at all. Where a step checks status in the admin UI, the runner's log lines provide the same signal.